**Why does Claude Code reject my `ANTHROPIC_FOUNDRY_RESOURCE` value?**

*I pasted our Microsoft Foundry endpoint URL into it and Claude Code won't take it.*

That environment variable takes only the resource name, such as `my-resource`. Claude Code refuses a URL or a host name there. You have two ways to point Claude Code at a Microsoft Foundry resource. The first is the name:

```bash
export ANTHROPIC_FOUNDRY_RESOURCE="my-resource"
```

The alternative is the full base URL, which has its own variable, `ANTHROPIC_FOUNDRY_BASE_URL`:

```bash
export ANTHROPIC_FOUNDRY_BASE_URL="https://my-resource.services.ai.azure.com/anthropic"
```

One of the two has to be present, because `ANTHROPIC_FOUNDRY_RESOURCE` is required if `ANTHROPIC_FOUNDRY_BASE_URL` is not set. Either trim your value down to the resource name, or remove it and supply the full base URL in the other variable.